Claude's Instrument Data to Allotrope skill produces either Allotrope Simple Model (ASM) JSON or flattened 2D CSV files from raw lab instrument output. The reason for these standardized formats is integration: the converted data is easier to bring into LIMS (laboratory information management systems), ELNs (electronic lab notebooks) and data lakes than the original instrument files are.